**Timeline of an agentic coding rollout in Anthropic's guide**

Chapter 03 of Anthropic's guide "Scaling agentic coding across your organization" says that the most successful agentic coding rollouts follow a deliberate expansion strategy, one that builds expertise and enthusiasm organically. Anthropic presents the strategy as what it has seen work, with Claude Code as the tool being adopted. It has three stages, and the same group of developers changes role in each.

**Stage 1: Start with power users.** The organization forms a pilot group of 20-50 developers who are already comfortable with AI-assisted tools. Anthropic asks leaders to regard these people as more than early adopters: they are the organization's future agentic coding champions.

**Stage 2: Launch with a hackathon.** The guide recommends a kick-off hackathon that unites the organization, in place of a phased rollout that leaves teams waiting their turn. Members of the pilot group now serve as mentors, sharing prompts and techniques while everyone learns together. According to Anthropic, this creates network effects that accelerate adoption and organic learning. The guide adds that ordering pizzas staves off hunger and drives participation.

**Stage 3: Scale through internal expertise.** As adoption grows, the pilot users evolve into internal consultants. Eventually, the guide says, the organization reaches the point where it can run its own agentic coding workshops. Early adopters lead the sessions and create ongoing educational content inspired by what they have learned themselves.